Adding a tool to a Claude API application takes four steps once the core tool-handling infrastructure exists. That infrastructure consists of a conversation loop, such as the Python function `run_conversation`, and a tool router, such as `run_tool`, which sends each tool call to the right function. The steps are: write the tool function implementation, define the tool schema, add that schema to the tools list in `run_conversation`, and add a case for the tool in `run_tool`. The Claude Academy course "Building with the Claude API" teaches this sequence with its reminder system example.